**Our team only finds out about close problems at the very end. Does Anthropic's finance plugin suggest any kind of regular check-in during month-end?**

It does. The close-management skill in Anthropic's finance plugin recommends a brief daily standup of 15 minutes throughout the close period, run in four steps. First, review the status board by walking through open tasks and flagging any that are behind. Second, identify blockers, meaning any issues that prevent a task from being completed. Third, reassign or escalate: adjust who owns a task, or escalate a blocker so it is resolved quickly. Fourth, update the timeline. If any tasks are at risk of missing their deadlines, assess what that does to the overall close schedule.